Thinking tokens count as output tokens. This matters when reading Anthropic's August 2026 answer-format test, a 20-issue triage job on Claude Sonnet 5 that compared one-line, two-line and memo-style final answers. The requests carried no thinking setting, so Claude Sonnet 5 ran at its default, and about half of the responses included thinking. The output token figures for the three formats therefore cover the thinking as well as the visible answer.